KYC screener is an agent template in the finance and operations group of Anthropic's ten pre-built reference architectures for financial services work with Claude. KYC covers the onboarding checks that a compliance team runs on new clients. The agent assembles entity files, reviews source documents, and packages escalations for compliance review, and a firm can customize the template to its own review steps.